# How Claude Tag reaches Google Drive, Calendar, and Gmail

Claude Tag can be given a shared connector to Google. Once an admin has connected Google Drive, Google Calendar, and Gmail, Claude is able to read documents, spreadsheets, calendar events, and email from any channel where the connector is on. The identity behind those reads belongs to Claude: it connects with a credential of its own and does not borrow a person's.

This shared connector works by calling Google's HTTP APIs. It is distinct from the personal connectors that members set up in claude.ai. A member's own Google connector applies in one-to-one DMs. Claude may also use that personal connector inside a channel, but only for that member's own tasks and only after the member has allowed it.

The credential for the shared connector comes from one of two routes in the **Add a connector** dialog. The first is Google sign-in, offered through the **Google Drive**, **Google Calendar**, and **Gmail** entries. The second is a GCP service-account key, entered through the **Custom connector** entry. Whichever route the admin takes, two things are created: the credential itself, and an allowed-websites rule that covers the Google hosts the connector uses.

With a service-account connector, the credential is applied by a component called the Agent Proxy. The Agent Proxy injects it at the network boundary, which lies outside the sandbox.